**The Send plugin for Claude: an overview**

Send is a plugin listed in the Claude marketplace on claude.com. Its job is publishing: a user creates any piece of HTML in Claude, and Send turns it into a link that can be shared with other people. The tagline on its listing puts the division of labor in two sentences: "Create HTML in Claude. Share it with Send."

The plugin exposes two tools to Claude, named CreateDocument and EditDocument.

Several features surround the basic publishing step, according to Send's listing. Pages can be uploaded directly for hosting on the user's own domain. Custom HTML templates are available, content can be created from a mobile device, and the user can be notified in Gmail when the published web site is opened.

The listing also describes where Send stands among other tools. It calls Send an alternative to Artifacts and Gamma and says that Send carries zero Claude branding. For prototypes and widgets, it presents Send as an alternative to Lovable, Bolt and v0. Sales pitch decks, websites and supporting code for web applications appear in the same list of things that can be built. These comparisons are claims made by the listing itself, which gives no benchmarks or feature tables to accompany them.